Six quick steps for finding and closing security gaps, most achievable in days or weeks, made up the first post of Anthropic's series "Giving defenders the advantage." Work needing more investment came afterward: seven longer-term projects meant to keep security teams hardening against attacks enabled by AI. Michael Moore, Cybersecurity Lead at Anthropic, described them on December 18, 2026, under the title "Seven security projects for defenders to start now."